**Decision Guide: Choosing Integration Work at the Scale Stage**

Workflow lock-in is the term Anthropic's "The Founder's Playbook: Building an AI-Native Startup" uses for a product becoming so embedded in customers' daily operations that it is hard to leave. The guide's advice on creating it can be sorted by the situation a founder faces.

**If it is unclear where the product has taken hold,** start with a map. The playbook names this as the first step: ask Claude to map the current customer base by integration depth. Segment by segment, identify which workflows customers have built on the product and which integrations they depend on. The result reveals where the product is sticking and where it needs to go deeper.

**If target users depend on systems the product does not yet connect to,** add native integrations. The playbook's argument is that more integrations mean more surface area on which a customer can construct workflows that rely on the product. It says Claude Code helps spin these up quickly, and it mentions data pipelines and project management tools among the systems worth connecting, along with others that target users depend on.

**If customers use the product but cannot build on it,** give them the means to do so. APIs, webhooks and SDKs let customers build on top of a product, and the playbook states that Claude Code can produce all three. Anthropic's guide ranks this above simple use and describes it as "the deepest form of lock-in."

In this division of labor, Claude handles the mapping of customers and Claude Code handles the building of integrations, APIs, webhooks and SDKs.